**How are the PDFs read in for the Uber vs. Lyft comparison with Claude and LlamaIndex? One big folder load?**

Each file gets its own load. The Claude Cookbook SubQuestionQueryEngine recipe (March 1, 2024) calls LlamaIndex's `SimpleDirectoryReader` once per PDF in Python, naming the file in `input_files`:

```python
from llama_index.core import SimpleDirectoryReader

lyft_docs = SimpleDirectoryReader(input_files=["lyft_2021.pdf"]).load_data()
uber_docs = SimpleDirectoryReader(input_files=["uber_2021.pdf"]).load_data()
```

The two files are the companies' 2021 10-K SEC filings. In the recipe's run, Lyft's filing loaded as 238 pages and Uber's as 307 pages. The two lists stay separate, and each one later gets its own index.